**If my agent spawns a subagent from a conversation, the subagent automatically reuses the parent's Claude prompt cache, doesn't it?**

No, sharing is conditional. Anthropic says subagents and conversation branches share the parent's prompt cache only when the fork's prefix is byte-identical, the fork runs on the same model, and it uses the same effort setting. Those conditions follow from how the cache works. Claude's prompt cache, the saved state of an already processed prompt, has three practical constraints: it is pinned to a specific model, reads must be byte-exact across the full span of the prompt, and it has a limited time-to-live (TTL). A subagent on a different model, or one whose prefix has been reworded, does not get the parent's cache.